**Comparison: traditional fine-tuning and Amazon Bedrock Model Distillation for Claude**

Anthropic announced on December 3, 2024 that distillation for Claude 3 Haiku was available in preview in Amazon Bedrock. Distillation transfers knowledge from a "teacher" model to a "student" model. In this offering the teacher was Claude 3.5 Sonnet and the student was Claude 3 Haiku, which Anthropic described as its most cost-effective model from the last generation.

Anthropic explained the feature by contrasting it with fine-tuning:

| | Traditional fine-tuning | Amazon Bedrock Model Distillation |
|---|---|---|
| Training data | Developers craft examples manually | Synthetic data is generated from Claude 3.5 Sonnet |
| Ongoing work | Developers continuously adjust parameters | The entire process is automated |

The automated process has three steps:

1. Generate synthetic training data from Claude 3.5 Sonnet.
2. Train and evaluate Claude 3 Haiku.
3. Host the final distilled model for inference.

To produce its data, the service automatically applies different data synthesis methods. These range from generating similar prompts to creating new high-quality responses based on the example prompt-response pairs that the customer supplies.

Anthropic's claim about the result was limited to specific tasks: on those, distilled Claude 3 Haiku could reach Claude 3.5 Sonnet-like accuracy with no change to Claude 3 Haiku's price or speed. The company said this allowed customers to run sophisticated tasks such as retrieval augmented generation (RAG) and data analysis at a fraction of the cost.